Not every organization can disable Anthropic's Compliance API on its own; Claude Console organizations with Enterprise Frontier Safeguards are an example. Whenever the self-service route is closed, the next step is to ask Anthropic, either through the organization's Anthropic account team or through Anthropic support, reachable at https://support.claude.com. Before asking, keep in mind that activity and transcripts left uncaptured while the Compliance API is off can't be recovered later.